Writing Python tests for a town-newsletter drafting tool, a developer fakes the redirect that follows a customer's approval. Her fixture names `auth.claude.com` as the issuer, since that is where the browser just came from.

Real callbacks look different. In Claude Platform OAuth (beta; values may change), the redirect has three query parameters. `iss` is `https://identity.anthropic.com/users`, which differs from the endpoints' host, and the app checks that it is present and matches. `state` must equal the value that the app sent in the authorization request. `code` is the authorization code, which the app exchanges at the token endpoint.

```python
def check_callback(params, sent_state):
    if params.get("iss") != "https://identity.anthropic.com/users":
        raise ValueError("missing or wrong iss")
    if params.get("state") != sent_state:
        raise ValueError("state mismatch")
    return params["code"]
```